A developer at a small travel-booking company runs an assistant built on Claude. Some requests are simple lookups, while others involve untangling a multi-city itinerary. She wants to know how much the model should deliberate on each kind, since she is watching her bill, her response times and the quality of the answers all at once.

Anthropic's Code with Claude session "The Thinking Lever," from the San Francisco event, addresses this question. Its premise is that adaptive thinking and effort controls hand developers a new decision: how much Claude should reason for a given task. The session covers thinking budgets and effort levels, along with the tradeoffs among cost, latency and quality that come with them, which are the three things she is trying to balance.

She can watch the recording through the session's page at claude.com/code-with-claude/session/sf-the-thinking-lever.